**Q: What do I lose by signing in with `--scope "org:admin"` rather than `--admin`? `ant` refused the second form for our Claude Console organization.**

You lose the ability to call Claude with the resulting token. It can manage your organization, but it can't do things like send a message.

The swap is the right fix when the sign-in fails with `This organization doesn't allow signing in without an API key`. Rerun the commands with the flag changed:

```bash
unset ANTHROPIC_API_KEY
ant auth login --profile admin --scope "org:admin"
export ANTHROPIC_AUTH_TOKEN=$(ant auth print-credentials \
  --profile admin --access-token)
```

`--admin` adds `org:admin` to the scopes that a sign-in already requests, whereas a token holding only the `org:admin` scope is limited to managing the organization.